**Architecture decision record: where a chat feature calls Claude**

**Context.** We are adding a chat panel to a web app and to a React Native app. Both should display a reply from `claude-opus-5-6` progressively, and we want to save each finished reply. The library under consideration is the Anthropic TypeScript SDK, `@anthropic-ai/sdk`.

**Constraints.** Neither client is a default home for the SDK. Web browsers are a listed runtime, but the SDK disables browser use by default to avoid exposing API credentials. React Native is not supported at this time. Anyone who wants an additional runtime can open or upvote an issue on the `anthropics/anthropic-sdk-typescript` repository on GitHub.

**Decision.** The SDK runs in our Node.js backend, and both apps talk to that backend. For streaming, the backend uses the helper `messages.stream(...)`:

```typescript
const anthropic = new Anthropic();

const stream = anthropic.messages
  .stream({
    model: "claude-opus-5-6",
    max_tokens: 1024,
    messages: [{ role: "user", content: "Suggest a name for a bakery." }]
  })
  .on("text", (text) => {
    console.log(text);
  });

const message = await stream.finalMessage();
```

The `"text"` handler receives text as it arrives, and in production it forwards that text to the app instead of logging it. The awaited `finalMessage()` supplies the complete message that we store.

**Alternative considered.** Calling `client.messages.create({ ..., stream: true })` returns nothing but an async iterable of stream events. It consumes less memory, since it never assembles a final message object. We rejected it because storing the whole reply would mean writing the accumulation that `messages.stream(...)` already provides along with its event handlers.